Occasionally Claude's output fails to fit the schema you supplied. If you are using the beta tool runner in a Claude SDK to loop over tool calls, you may see the loop end at that turn, provided your code left the turn's messages alone. With a JSON output format, a parse error may be raised in place of that exit. On models later than Claude 5.5, the stop reason that can identify the situation is `schema_enforcement_failed`.